# Course map: AI Fluency for Scientists (beta)

Claude Academy's AI Fluency for Scientists (beta) is a structured program for approaching work in an AI-fluent way. Its 40 lessons take about 3 hours, and finishing them earns no completion badge. The lessons are grouped into six sections.

| Section | What the learner has at its end |
|---|---|
| Lay the groundwork | An understanding of approaches to collaborating with AI, and rules for what to share |
| Give AI the context and goals it needs | An AI that already knows the learner's research, methods and goals, plus five experiments to try |
| Build good habits for working with AI | Seven habits that get better results from any AI tool |
| Learn to work agentically | A tested skill that does part of the work, and an agent that reports on the field every week |
| Find the edge of Claude's evolving capabilities | A first-hand sense of how far AI can go today, and a more ambitious version of one idea |
| Set benchmarks for the progress that matters to you | A personal benchmark for new models |

Working agentically means handing over a whole workflow instead of directing every step in a chat.

The course lists three things that learners build: a workspace in which Claude already knows their research, an agent that finds new papers in their field and sends a weekly report, and a five-task benchmark that shows whether a new model is better at their work.

Lesson 7, "Give the AI the right context," is a 5-minute exercise. Learners open claude.ai in two browser tabs, put the same question to Claude in each, add more context in the second, and then compare both answers side by side.